Get Connector Usage (`GET /v1/organizations/analytics/connectors`), a beta endpoint of the Claude API that returns per-connector usage metrics, has two access requirements. First, the organization must be on a Claude Enterprise plan, since that is the plan the endpoint is available to. Second, the request must be made with an API key that has the `read:analytics` scope. Both conditions apply whether the call asks for a single day or for a date range.